**Keeping track of a code execution container that can expire**

Code execution containers have an expiration, and a stateful agent whose container has expired needs to restart its workflow. An agent using Programmatic Tool Calling (PTC) on the Claude API's beta messages API can check two values on each response: which container is running Claude's code, and when it expires. The Python agent in the Claude Cookbook (November 24, 2025), whose run finished before expiration, gets them from `response.container.id` and `response.container.expires_at`:

```python
container_id = response.container.id
print(f"\n[Container] ID: {container_id}")
print(f"[Container] Expires at: {response.container.expires_at}")
```

It first confirms that `response.container` exists.